A cluster of questions on one topic around a new product shows Asana's enablement team where more training or information is needed. The team gets that signal, along with more time for strategic and higher-priority work, from the way product questions are handled in a shared Slack channel, according to an Anthropic article of September 29, 2026. When a question recurs and keeps being answered with the same record, a task to update training material and documentation is created for enablement by the AI agent that answers those questions.